Opening, listing and closing cloud browser sessions each has its own tool, named `create_browser_session`, `list_browser_sessions` and `close_browser_session`. Usage of search and fetch is covered by `get_search_usage` and `list_fetch_usage`, and two more tools, `get_wallet` and `guide_next_step`, round out the group. All seven are offered by the TinyFish plugin listed in the Claude marketplace.